A QA engineer is tired of a recurring bot message that clutters the incident channel. She didn't configure the bot and assumes she needs an administrator to turn the message off.

In a channel set up with Anthropic's oncall-kit, she doesn't. The scheduled jobs running there are called routines, and anyone in the channel can stop one. To see what is running, she asks:

```
@Claude what routines are set up in this channel?
```

Then she stops the one she means, filling in its name:

```
@Claude disable the {{routine name}}
```

`ONBOARD.md` notes that the same list is pinned in the channel canvas, Slack's shared doc attached to the channel, under the heading "Standing work in this channel".